A news publisher's internal tool builds request URLs from revision identifiers saved in its database. Some rows hold long timestamp-like numbers, and others hold strings that begin with `skill_version_`. The developer is leaving a beta and wants to know which values to keep.

The rows refer to versions of Agent Skills, folders of instructions, scripts and resources managed through the Skills API on the Claude API. Under the `skills-2025-10-02` header, URLs identified a version by an epoch-microsecond string. Without that header, URLs use the version ID, which starts with `skver_`, as in `skver_01AbCdEfGhIjKlMnOpQrStUv`.

IDs with the `skill_version_` prefix that were captured during the beta are accepted as input, so those rows remain usable. Wherever the database holds an epoch-microsecond value, the developer should store the version's `id` instead or use `latest`.